**Changing a password without editing the agent**

A theater's box-office team runs an agent that reconciles seat holds through a remote ticketing server. In their homemade setup, the server's access token is written into the same configuration as the agent's instructions, so every new token means editing that configuration.

Claude Managed Agents keeps the two apart. Its support for remote Model Context Protocol (MCP) servers, which is in beta, works in two layers. The MCP servers are declared on the agent. Credentials come from each session, which supplies them by referencing a vault. Secrets therefore stay out of the agent definition.

The team declares the ticketing server on the agent and has each session point to the vault. This differs from the Messages API, where `mcp_servers` travels with every request and an OAuth token is passed as `authorization_token`.